A developer at a small investment firm keeps an internal wiki of every integration the team connects to Claude, and each entry records the exact names of the tools that the integration brings. A colleague has asked to add the Carbon Arc MCP Server, which Carbon Arc describes as a data infrastructure layer that turns natural language questions into real-world signals through access to proprietary data. Its Claude marketplace listing names ten tools, and she copies them into the wiki exactly:

```
data_library
framework_to_insight
get_entities_from_insight
get_filter_options
get_insights_from_entity
ontology
search_docs
search_entities
search_insights
text_to_insight
```

Three of the names begin with `get_`, three begin with `search_`, and two end in `_to_insight`. The remaining two are `data_library` and `ontology`.